`--fork-session`, used on a Claude Code session that was running in a worktree, starts the forked session in the directory you launched Claude from. A worktree is a separate git working directory with its own files and branch. The fork doesn't re-enter the original session's worktree, and Claude Code leaves that worktree untouched. If you launch from the main checkout, for instance, the forked session begins in the main checkout.